The install scope check is a step in the legal-builder-hub cold-start interview, from Anthropic's anthropics/claude-for-legal repository. If the working directory is inside a project rather than the user's home directory, Claude is told to warn once that the plugin may be project-scoped and so able to read only files in that directory. The user must then confirm a choice: continue with project scope and move files into the folder, or pause to reinstall user-scoped as described in QUICKSTART.md. In the home directory, the check is skipped silently.